**Q: Our MCP tool does a one-time redemption after confirming with the user. The `requestState` is tied to the user, expires quickly and matches only that request. That makes it single-use, doesn't it?**

It doesn't. In the Multi Round-Trip Requests pattern of the MCP 2026-07-28 specification, `requestState` is the server's opaque context string, which the client sends back on retry. Binding it to the authenticated principal, a short TTL and an identifier for the originating request bounds the replay window and prevents cross-user and cross-request reuse. Those checks do not by themselves guarantee single use: the same principal presenting the same state on a matching request before expiry passes all three.

When a given `requestState` must be consumed at most once, as with one-time redemptions, the server MUST enforce that invariant server-side.